**From 2.8 to 3.1 times: a cheaper cache read widens the gap**

Halving the charge for tokens read from the prompt cache, from $0.20 USD at launch to $0.10 USD per million tokens, moves the cost of going uncached from 2.8 to 3.1 times the metered cost at `high` effort. At `medium` effort and the $0.10 USD price, the multiple is 2.4. Anthropic derived these by re-pricing recorded token counts over 478 SWE-bench Pro problems, and they describe prompt caching on the Claude Platform for Claude Sonnet 5.5; cache-read prices differ for other models.